Daniel runs operations for a design studio with a standalone Claude API organization. A colleague asks whether the feature he just switched on will let them pull conversations, uploaded documents and project contents programmatically.

With that organization alone, it won't. Anthropic's changelog states that reading chats, files, and projects through the Compliance API needs a Claude Enterprise organization. Admins of eligible standalone Claude API and Claude Platform on AWS organizations can turn on the Compliance API themselves on the Compliance page in Claude Console, but that switch doesn't remove the Claude Enterprise requirement.

What Daniel can set up is access to the Activity Feed: on the Claude API, he creates a new Admin API key after the Compliance API is on, since only such keys can read it. He tells his colleague that chats, files, and projects would require a Claude Enterprise organization.